While listing everyone who must hear about an unexpected safety problem, a regulatory affairs specialist has the review board and her institution's officials written down. She is unsure whether a federal office belongs on the list too.

The NIH/FDA protocol template in Anthropic's clinical-trial-protocol skill (anthropics/healthcare on GitHub) answers conditionally in Section 8.4.2. For research covered by an assurance approved for federal wide use by the Office for Human Research Protections (OHRP), the template states that Department of Health and Human Services (DHHS) regulations at 45 CFR 46.103(a) require institutions to promptly report any unanticipated problems to OHRP.

Her first step is therefore to check whether such an assurance covers the research. If it does, OHRP is a recipient, and the duty to report promptly rests on the institution. The template presents this as an addition to the written reporting procedures it cites under 45 CFR 46.103(b)(5).